**New to this API. After listing an RBAC Group's members, how do I tell whether I've got everybody?**

Look at `has_more` in the response. On the Claude API's List RBAC Group Members endpoint, this boolean says whether more results remain in the page direction you requested. When it is `true`, members remain beyond the ones in the current `data` array, and you fetch them by sending the `next_page` token as the `page` query parameter. When it is `false`, nothing further lies in that direction. Pages hold 20 members by default, so larger groups will span several of them unless you raise `limit` (the maximum is `1000`). The RBAC Groups API is for Claude Enterprise organizations only.